**Troubleshooting: `ValueError` on a non-streaming Claude API request in Python**

*Symptom.* A call to `client.messages.create()` in the Claude API Python SDK, made without streaming and with a large `max_tokens`, raises `ValueError`.

*Cause.* The SDK has a guard for long requests. It refuses a non-streaming request that it estimates will exceed about 10 minutes, because idle connections drop.

*Fix.* Any one of three changes suppresses the guard:

- Use the `client.messages.stream()` helper.
- Pass `stream=True` to `client.messages.create()`.
- Override `timeout` explicitly.

The helper is usually the best match, since streaming is the recommended default even for code that only wants the finished response. Calling `get_final_message()` returns the complete message, provides timeout protection, and requires no event handling:

```python
with client.messages.stream(
    model="claude-opus-5-6",
    max_tokens=64000,
    messages=[{"role": "user", "content": "Write a story"}]
) as stream:
    final_message = stream.get_final_message()
```

With `stream=True`, you get the raw event iterator instead, which uses less memory but does not accumulate a final message.

*After the fix.* A stream can still be interrupted, and in that case the content received so far may be incomplete. Have the application handle partial responses, and set timeouts that suit it. A lost connection is handled by wrapping the whole `with` block in `try` and catching `anthropic.APIConnectionError`, after which a retry is the appropriate response.